A wedding photographer logs in to a gallery-hosting site with her Claude account, opens Claude, and asks about last weekend's album. The site's connector isn't there. The developer had assumed that one step took care of the other.

Signing in with Claude, a beta service, gets her into the gallery site, but signing in to a product doesn't add that product's connector to Claude. To help her add it, the developer puts a **Connect to Claude** button on the page that follows sign-in and links it to the connector's listing URL:

```text
https://claude.ai/directory/connectors/SLUG
```

`SLUG` is a placeholder that the developer replaces with the slug of the gallery site's own listing. The button covers people who start at the product instead of starting in Claude.